**Sharing a customized `/incident-response` skill**

A customized `/incident-response` skill in Claude Cowork carries a team's postmortem template, severity definitions, and blameless-language rules. The original comes from the Engineering plugin, and the tailored version can be shared with teammates. Every on-call engineer then writes the postmortem the same way, and the review meeting begins at "is this right" instead of "who's writing this up."